Claude's maps and weather content, powered by Google Maps, does not pass users' prompts to Google. Claude instead transforms each query into a generic search request, and that request is what Google gets. The request is not the only data shared, however: Google also receives users' IP addresses and, if the users have consented, their location data, in order to return relevant results.